`https://www.example.com` and `https://example.com` both give the same result, `example.com`, once a leading `www.` is ignored. Sign in with Claude (beta) calls that shortened hostname a domain, and an OAuth app's domain is the one belonging to its homepage. The hostname still matters separately: on a live app, adding or removing `www.` in the homepage counts as a hostname change and limits sign-in to test users until Anthropic approves it.